# Design note: the cron tools behind Claude Code's session scheduling

Session-scoped scheduled tasks in Claude Code are prompts that run at a scheduled time within a session. Claude manages them through three tools.

| Tool | What it does |
| :- | :- |
| `CronCreate` | Schedules a new task from a 5-field cron expression, a prompt, and a choice of recurring or firing once |
| `CronList` | Reports each task's ID, schedule, next run time and prompt |
| `CronDelete` | Cancels the task with a given ID |

Next run times in the terminal rows under these calls require Claude Code v2.1.299 or later.

**Interface.** Naming the tools is optional. Asking `what scheduled tasks do I have?` gets a listing, and `cancel the deploy check job` removes a task. You may reference a tool directly instead, for example by asking Claude to run `CronDelete` on an ID from the listing.

**Identity and capacity.** Every task carries an 8-character ID, which is the value `CronDelete` accepts. One session holds at most 50 scheduled tasks at a time.

**Execution.** Once per second, the scheduler checks whether anything is due, and due tasks join the queue at low priority. A scheduled prompt therefore runs between your turns and never in the middle of a response. When Claude is busy at the due time, the prompt is held until the turn in progress finishes, so a long turn pushes the run later than its schedule.